Whichever of the five AWS managed policies a principal holds on Claude Platform on AWS, permission to authenticate with an API key comes with it. `AnthropicFullAccess` reaches that permission with `aws-external-anthropic:*`, and `AnthropicLimitedAccess` inherits it as part of the `AnthropicInferenceAccess` action set. The remaining three, `AnthropicInferenceAccess`, `AnthropicReadOnlyAccess` and `AnthropicSelfHostedEnvironmentAccess`, spell it out among their grants. The IAM action behind it corresponds to no API route and is named `CallWithBearerToken`.